**`client.skills.create` in the Anthropic Python SDK**

`client.skills.create` uploads a Skill (a folder of instructions, scripts, and resources for Claude) to a Claude Platform workspace. The call below passes a `display_name` and a `files` argument built with the `files_from_dir` helper, imported from `anthropic.lib`. The folder given to the helper contains `SKILL.md`. The returned `skill.id` is the ID that future requests reference.

```python
import anthropic
from anthropic.lib import files_from_dir

client = anthropic.Anthropic()

skill = client.skills.create(
    display_name="Status Report Generator",
    files=files_from_dir("status-report-skill"),  # folder containing SKILL.md
)

print(skill.id)
```